Kwame has a folder of garden center help articles and wants one Claude API request to search all of them and show which article backs the answer. He is unsure where the articles, the question and the bot's role belong.

The citations feature returns references to supplied documents and accepts several at once. The Claude Cookbook citations example, published March 14, 2024, arranges them this way: the list of document blocks is the content of one user message, a second user message carries the question as a text block, and the system prompt describes the support-bot role. Adapted in the Anthropic Python SDK, with `articles` holding title and body pairs:

```python
import anthropic

client = anthropic.Anthropic()

documents = [
    {
        "type": "document",
        "source": {"type": "content", "content": [{"type": "text", "text": body}]},
        "title": title,
        "citations": {"enabled": True},
    }
    for title, body in articles
]

response = client.messages.create(
    model="claude-sonnet-5-5",
    max_tokens=2048,
    system="You are a customer support bot working for a garden center.",
    messages=[
        {"role": "user", "content": documents},
        {
            "role": "user",
            "content": [{"type": "text", "text": "Here is the user's question: When do bulbs ship?"}],
        },
    ],
)
```